`memory/s2-without` is the label of the baseline run in the memory demo of the Claude Cookbook context engineering notebook (March 20, 2026). The agent had the Claude API memory tool (`memory_20250818`), but its `/memories` directory was empty. It searched again from scratch and read all eight review documents, among them the four on C. elegans, mouse, killifish and yeast that Session 1 had already read. The run finished after 9 turns with a peak context of 333,977 tokens.